Auto-compact is the Claude Code feature that summarizes earlier parts of a conversation automatically to free context space, and it is on by default. While it is on, a `Context exceeds` warning from `/context` asks nothing of you, even though the warning mentions `/compact` and `/clear`. Send your next message as usual. Should that message still fail with `Prompt is too long`, use the recovery steps for that error, which include running `/compact` or `/clear` and disabling unused MCP servers with `/mcp disable <name>`.